**Seeing one line per issue from dashboards and alerts**

An operations or on-call team that wants its dashboards and alert channels reduced to one line per issue can hand the watching to Claude in Slack. Claude can run scheduled dashboard checks, and it can look into alerts when they come in. The product that does this is Claude Tag, prompted by mentioning `@Claude` in the channel that receives the alerts. A Monitoring connection on that channel (Datadog, Sentry and PagerDuty are examples) is required.